Saved conversations from a comic-colorizing studio's agent contain odd leftovers: a blank assistant turn in one, a cut-off tool call in another, an unanswered pause in a third.

All three come from storing Claude's response without checking it. A loop for async tools on the Messages API decides when, and whether, a response enters `messages`. Anthropic's Python loop follows three rules:

- A response with tool calls is appended only after the hold (the time spent leaving a `wait` call unanswered) has ended, so an error during the hold leaves no call unanswered.
- An empty response is never appended.
- A response whose `stop_reason` is neither `tool_use` nor `end_turn` is left out. `max_tokens` is one example, since it can cut a tool call short. The example loop ends there.

```python
if response.stop_reason not in ("tool_use", "end_turn"):
    return
# ... the hold, then the first results ...
if response.content:
    messages.append({"role": "assistant", "content": response.content})
```